Amara commutes by train and prefers reading to taking courses. She is designing a Claude-based research assistant for a consulting firm and wants Anthropic's own writing on the subject to work through on the way in.

The Claude Platform page on Claude Academy (academy.claude.com/products/platform) recommends six pieces under "Learn more". Five are articles on www.anthropic.com:

- "Building effective agents"
- "Writing effective tools for agents"
- "Effective context engineering for AI agents"
- "How we built our multi-agent research system"
- "Contextual retrieval"

The sixth, "Prompt engineering overview", lives on platform.claude.com. Going by the titles, Amara could begin with "Building effective agents" and then read "How we built our multi-agent research system", which is closest to the assistant she is designing.